**Two executives on BlueFlame AI and Claude: a comparison**

Anthropic's case study of BlueFlame AI, a company that uses Claude to power analysis for investment teams, quotes two of its leaders. Their remarks approach the business from different sides.

| | Henry Lindemann | Ed Chu |
|---|---|---|
| Role | COO and co-founder | CTO |
| On the customers | They are lean organizations, "businesses with institutional expectations." | Financial institutions "have very low risk tolerance." |
| A further claim | BlueFlame can "do something unique in the market." | Anthropic "was clearly ahead of the competition" on trust and security. |

Lindemann described the market. The alternative investment managers that BlueFlame serves must carry out sophisticated financial analysis at institutional scale with small staffs, and he said that some may have 50 people managing a very significant pool of capital. He also spoke about BlueFlame's commercial results. The Claude-powered capability, in his account, is driving client acquisition and retention, "while proving that generative AI really works for investment firms."

Chu explained the vendor choice. BlueFlame picked Claude to satisfy the stringent requirements of financial institutions, and his judgment about trust and security was a reason for that selection. He also offered a forecast, which fits BlueFlame's view that AI is key to leveling the playing field in investment analysis: "As teams get more comfortable with the technology and it improves, we see AI playing a bigger role in the investment decision process itself." That prediction depends on two conditions, growing comfort among teams and improvement in the technology.